https://platform.claude.com/spending/rate-limits is the address of the Rate limits page in the Claude Console. Opening it lets an organization see its Claude API rate limits, which are the maximum requests per minute (RPM) and tokens per minute (TPM). The monthly cost cap is viewed elsewhere, on the Console's Spend limits page.